The MCP tunnels page of the Claude Console (`platform.claude.com/workspaces/default/resources/mcp-tunnels`) leads to each tunnel's detail page, which shows the tunnel domain. Use the sidebar's workspace picker to select the workspace holding the tunnel. MCP tunnels on Claude Platform are in research preview. After a programmatic-access install of Anthropic's Helm chart, the same value can be read from the cluster instead:

```bash
kubectl -n mcp-tunnel get secret mcp-tunnel \
  -o jsonpath='{.data.tunnel-domain}' | base64 -d
```